**Defaults for all tools from an MCP server**

All the tools from one MCP server have a resolved default configuration on a Claude Managed Agents agent, and the Anthropic Terraform provider, a public beta, exposes it for reading. Two values make up that default: a Boolean named `enabled`, and `permission_policy`, the permission policy for tool execution. Neither can be set through the data source. In `anthropic_beta_agent`, they appear in the MCP toolset entry under `default_config`:

```
tools.mcp_toolset.default_config.enabled
tools.mcp_toolset.default_config.permission_policy
```